Before using programmatic tool calling on the Claude API, a developer had to check which version of the code execution tool the request declared. As of June 18, 2026, earlier versions fell below the required minimum. The fix involved one field and no beta header, and it also brought REPL state persistence. The tool's `type` had to name at least this version:

```json
"type": "code_execution_20260120"
```